**Q: I administer our Salesforce org and I'm going through the Sales Analytics Agent plugin. My understanding is that the skill is read-only but the bundled server could still change data. Have I got that right?**

Yes, that is correct. In Sales Analytics Agent, the Claude marketplace plugin for preparing Salesforce pipeline reviews, the skill only reads. The Salesforce server included with the plugin can do more: besides reading, it can create, update and delete records that your account can edit.

So the skill's read-only behavior is not by itself a guarantee that nothing can be written through the connection. The plugin's listing says how to close that gap: "Block its write tools to enforce read-only." The write tools in question belong to the Salesforce server, and the records at stake are those that the connected user's account has permission to edit.